An administrator allows outside websites in Claude Desktop's Browser pane for the whole organization through server-managed settings, yet one laptop still blocks them. Restarting doesn't help.

A value on that laptop is the likely reason. A feature turned off with `browserExternalPageTools`, `disableMobileSimulatorTools`, `disableBrowserExternalNavigation`, or `disableRemotePreviewScripts` in a computer's highest-ranked MDM policy or managed settings file stays off there, even when server-managed settings leave the key unset or allow the feature. To turn the feature back on, he removes the value wherever it was set.

This behavior requires Claude Desktop v4.4212.0 or later for the first three keys, and v5.1231.0 or later for `disableRemotePreviewScripts` in the Browser pane. An administrator who wants a feature to stay off this way should not use a user-level `HKCU` registry value for it.